**Claude Code exits when started with `--plugin-dir` or `--mcp-config`**

Four flags load plugins, agents or servers from arbitrary paths: `--mcp-config`, `--agents`, `--plugin-url` and `--plugin-dir`. An organization can switch them all off. In that case `claude` exits and explains that `Plugins, custom agents, and MCP servers can only be loaded from sources your administrator has approved.` The message also names the managed setting responsible, as in `--plugin-dir is disabled by your organization's managed settings (disableSideloadFlags)`.